# Troubleshooting: a refusal still arrives with client-side fallback enabled

Client-side fallback is beta middleware in the Claude SDKs that resends a refused request to the next model on your list. If your application still receives a refusal, work through these questions.

**Was the response streamed?** During a retry in a stream, the middleware appends the fallback model's events to the open stream, and the final message names the serving model. Some refusals are not retried in streams, though. Keep a stop reason check in all streaming code.

**Did every model decline?** When the list is exhausted, you get the last refusal back, not an error. The `fallback` blocks in the response mark the handovers between models.

**Which method did you call?** The middleware handles the SDK's beta Messages methods. In Python, use `client.beta.messages.create` or `client.beta.messages.stream`.

**Is the request going through Managed Agents?** The feature works on the Messages API alone. Under Managed Agents, your application must deal with the refused turn another way.

**Is the model supported?** Compare it with this list, grouped by family:

| Family | Supported models |
|---|---|
| Fable | `claude-fable-5-2`, `claude-fable-5-1`, `claude-fable-5` |
| Mythos | `claude-mythos-5-2`, `claude-mythos-5-1`, `claude-mythos-5` |
| Opus | `claude-opus-5-6`, `claude-opus-5-5`, `claude-opus-5` |
| Sonnet | `claude-sonnet-5-6`, `claude-sonnet-5-5` |
| Haiku | `claude-haiku-5-5` |